Priya is building a desktop coding assistant in TypeScript and wants a small panel showing how full the agent's memory of the conversation is. She has started tallying message lengths by hand and sketching her own colored chart.

The TypeScript Agent SDK (`@anthropic-ai/claude-agent-sdk`) already reports this through `getContextUsage()`, a method on the `Query` object that `query()` returns. It resolves with an `SDKControlGetContextUsageResponse`. With the default `detail` setting, that response includes the payload Claude Code renders for the `/context` command in an interactive session. Priya gets the token counts, along with display fields such as `color` and `gridRows` that Claude Code uses to draw the `/context` usage grid.

```typescript
// q is the Query object that query() returned
const usage = await q.getContextUsage();
console.log(usage.totalTokens, usage.gridRows);
```